**Do I have to write the tool loop myself to use async tools?**

*I like the idea of Claude continuing to work while a slow tool runs, but I'd prefer not to maintain the loop. Is there a hosted option?*

There is. On the Claude Messages API, async tools assume that your application owns the loop: it runs the slow work, tracks which calls are still open, waits, and sends each result when it is ready. If you want Anthropic to run the tool loop for you, look at async tools in Claude Managed Agents instead.

The choice comes down to who operates the loop. With the Messages API it is your code, and with Claude Managed Agents it is Anthropic.